**Q: I'm new to Cowork. Screenshots from the built-in browser have grey boxes over some form fields. What are those, and does it mean Claude can't see any card numbers?**

The grey boxes come from Claude Desktop v6.28899.2 (2026-11-19). In third-party deployments, the built-in browser in Cowork (`builtinBrowserEnabled`) began hiding recognized password, one-time code, card and Social Security number fields from Claude. Screenshots showed grey boxes in their place, and page text left them out.

It doesn't mean that every such number is hidden. The feature can miss fields, and screenshots still show numbers that a page prints.